**Q: gopls-lsp for Claude Code: that's just for `.go` files, correct?**

Yes. The README for gopls-lsp, the plugin that provides a Go language server for Claude Code, lists a single entry under "Supported Extensions":

```
.go
```

Files ending in `.go` are the ones that the plugin supports, and no other extension appears in that list. The code intelligence, refactoring and analysis that gopls-lsp brings to Claude Code are therefore documented for Go source files with that extension. The plugin is found in the `plugins/gopls-lsp` folder of Anthropic's `claude-plugins-official` repository on GitHub.